To get its people into Claude certification exams, a firm needs to belong to the Claude Partner Network, since the exams are available to the network's members. Joining costs nothing, and both sign-up and practitioner registration happen at claude.com/partners. Study material is found in a separate place: preparation courses for every credential are in the Anthropic Partner Academy.